**Adding Claude's organization tag without losing a key's other tags**

Imagine an Azure Key Vault key tagged `team=platform` that will now act as a customer-managed encryption key (CMEK) for Claude. Adding the organization tag overwrites the tags on the key's current version, so `team=platform` survives only if it's repeated in the same call:

```bash
az keyvault key set-attributes \
  --vault-name <your-vault-name> \
  --name <your-key-name> \
  --ops wrapKey unwrapKey \
  --tags anthropic-org-<ORGANIZATION_UUID>=true team=platform
```

Afterward the key permits only wrapping and unwrapping. The command responsible, available in Cloud Shell or the Azure CLI, is `az keyvault key set-attributes`, used instead of creating a key.